A founder assumes that if most directors sign an approval by email, the matter is settled. The company's new general counsel is unsure that the state where it was formed allows this.

Step 4 of the `/written-consent` skill, in the corporate-legal plugin of Anthropic's claude-for-legal repository, tells Claude to check the state of incorporation in `~/.claude/plugins/config/claude-for-legal/corporate-legal/CLAUDE.md` and to research that state's written-consent requirements before drafting. One question is whether a board written consent requires unanimity or permits a lower threshold. Another is whether notice to non-signatory directors is required, and on what timing; for stockholder consents, the same is asked about non-signatory stockholders. A further question is which form of signature is valid: wet ink, electronic or counterparts. The skill supplies the questions for research, and anything uncertain is to be flagged for attorney verification.